# Reference card: inputs and outputs of browser use member tools

Claude's browser use tool (`browser_toolset_20260801`, stable on the Claude API) is a bundle of individual actions called member tools. The entry declares 31 of them. Claude gets 27 by default, while `javascript_exec`, `file_upload`, `read_console`, and `read_network` show up only after you enable them. Keep the first two off unless a task requires them. Your executor, the code that drives the browser, receives each call and answers with a `tool_result`.

## What arrives

A call's `input` holds exactly the parameters listed for that member. Where `tab_id` is optional and Claude omits it, the call targets the active tab. The Claude API tells Claude about each member's input bounds and output conventions but does not enforce them. A click at `x: 4000` on a viewport 1280 pixels wide therefore reaches your executor unchanged, and your code must validate it and apply the conventions.

## What goes back

| Members | Required content | Extra `image` allowed? |
| --- | --- | --- |
| `screenshot`, `zoom` | An `image` block | The image is the result |
| `new_tab`, `list_tabs`, `switch_tab`, `close_tab` | Exactly one `browser_state` block | No |
| All remaining members | A `text` block | Yes |

A `browser_state` block reports browser context such as tab titles and URLs. The `text` block is either the member's output or a brief acknowledgment like `Clicked element ref_2.`

The optional `image` is typically a screenshot captured after the action. Attaching it lets Claude see the outcome without spending another call on `screenshot`.

Three content block types are permitted in a member `tool_result`: `text`, `image`, and `browser_state`. Nothing else may appear there.